**Q: Someone asked me whether Claude can reach Datadog from one of our Slack channels. I've been tracing bundles from the org level down by hand. Is there a faster way?**

Open that channel's page in the Claude Tag admin console and read its Claude's access table. The table is already the resolved answer: it shows every connection and repository the channel ends up with once the access bundles (packages of connections, repositories and similar items) of the channel, its workspace and the organization-wide root are unioned together. Each entry is labeled with where it came from, so you don't need to reason about inheritance yourself. One limit applies: the table covers the channel's shared work and leaves out members' own connectors. Claude Tag, Claude in Slack, runs on Team and Enterprise plans.